Placing an MCP server behind a Claude Enterprise MCP tunnel starts with a look at its address. It has to be reachable over IPv4, the only IP version the proxy uses for MCP servers. An address in the RFC 1918 private ranges is accepted by default. Any other address requires you to allow another address range first. Otherwise the proxy refuses to connect, and the log entry that marks the refusal is `IP validation failed`.